For TRES Finance balances on an arbitrary date, the tres-report-create skill (TRES Finance plugin for Claude Code) favours the Time Capsule report, `HISTORICAL_BALANCE`. The reason is that the archive alternative only works when a commit snapshot already exists for the chosen date, and it remains pending if there is none. That archive report is `ARCHIVED_BALANCES`, and its trigger query is `organizationBalance`.